**`displayName` and `description` taken from a top-level `SKILL.md`**

`displayName` is a plugin manifest field that the Claude Enterprise Plugins API can fill from a top-level `SKILL.md`. That file adds to the manifest if its frontmatter declares plugin components under a manifest key such as `commands` or `mcpServers`. The frontmatter's `name` then becomes the manifest's `displayName`, cut to its first 64 characters. A `description` that the manifest takes from the same file is cut to its first 500 characters. If `plugin.json` sets the same value, `plugin.json` wins.